**What `quote-build` receives about an awarded bid**

To cost work done by an outside supplier, the `quote-build` skill in Claude for Manufacturing is told which RFQ line and process the bid covers and who the supplier is, including vendor ID, approval status and whether it is a single source. It also gets a unit price with currency for each quantity break, the bid's reference and received date, tooling, a lead time from a named event, a validity date, and who awarded it on what date.

```
Outside processing — EH-RFQ-0912 line 1, black oxide
  Supplier: Example Finishing (VEND-5120), approved, single source
  Unit price: 3.10 USD at 50; 2.20 USD at 200 — bid SRC-2026-10-14-PN-4471-B-BO/VEND-5120/1, received 2026-10-22
  Tooling: none stated as required · Lead time: 5 working days from receipt of parts
  Valid until: 2026-12-21 · Awarded by Dana Whitfield, 2026-10-27
```

That block is the sample sourced outside-processing line from `bid-comparison.md`, a reference file of the `supplier-quote-request` skill.